A contractor maintaining a security-alert investigation agent sees four quick ways to shrink the Claude API bill: cap how much each run may spend, make the model think less, pick a smaller model, or split the work among several models. All four look like short edits, so he wants to start there.

These are the tradeoff levers: budgets, effort, model choice and multi-model architectures. They exchange cost for intelligence. Each one changes what the model can do, and pushing one too far costs quality that the free wins never touch. They therefore come last, after prompt caching, input-token hygiene, loop hygiene, output-token hygiene and batch processing.

A tradeoff also needs an eval before it is applied. The contractor's own manual review can gate free wins, but it never clears a tradeoff.